# How to shape the text Claude writes before a tool call

In the Claude Messages API, a response that calls a tool often opens with a short comment to the user. These steps use Claude Opus 5.6 and a custom `get_weather` tool.

**1. Keep `tool_choice` on `auto`.** This parameter controls whether a tool call is required. The `auto` type runs on all Claude models and allows thinking or explanation ahead of a call. On models that accept forced tool use, such as Claude Opus 5, the `any` and `tool` types produce a response that starts at the `tool_use` block with no explanation, even if you ask for one.

**2. Learn the response shape.** Asked "What's the weather like in San Francisco right now, and what time is it there?", Claude Opus 5.6 might return a `text` block followed by a `tool_use` block:

```json
{
  "role": "assistant",
  "content": [
    {
      "type": "text",
      "text": "I'll help you check the current weather and time in San Francisco."
    },
    {
      "type": "tool_use",
      "id": "toolu_01A09q90qw90lq917835lq9",
      "name": "get_weather",
      "input": { "location": "San Francisco, CA" }
    }
  ]
}
```

The comment tells the user what is happening and makes the exchange more conversational.

**3. Guide the tone and content.** Two means are available. Describe the commentary you want in the system prompt, for instance one brief sentence naming the lookup. You can also place sample remarks in `<examples>` within your prompts.

**4. Handle the result as normal prose.** Claude Opus 5.6 may phrase its explanation in different ways and take different approaches to it. Display or store the `text` block as you would any other assistant output. Avoid parsing it for a fixed prefix or layout, and read the tool name and arguments from the `tool_use` block.